**Q: Our workers get preempted often. Is there a Claude Managed Agents pattern in Python that picks custom tool calls back up afterwards, and what's the catch?**

Use the reference custom tool loop. The simple streaming loop has no handling for a dropped stream or a restart. The reference loop keeps each call's state from the session's own events, so it can reconnect, and a fresh process can read the history and carry on.

The catch is repeated execution. A tool that was running at the moment the process died runs again after the restart. Suppose your tool appends a row to a table and the worker is killed just after the write but before the result is sent: the append happens a second time. Design every custom tool so that running it twice does no harm. The loop needs Python 3.11+ and `anthropic` 2.19.0+.